**We have services in Go and TypeScript that execute custom tools for Claude Managed Agents. What minimum SDK versions respect permission outcomes automatically?**

You need Go SDK 2.17.0 or later and TypeScript SDK 1.16.0 or later; for Python, the minimum is 2.16.0. The tool runners in those versions act on each custom tool call's `allow`, `ask` or `deny` outcome for you, and so do the environment workers.

One duty stays with your application: for a call that evaluates to `ask`, you still send the `user.tool_confirmation` event yourself. Older tool runners and environment workers can run denied calls, so update to the latest SDK version before setting a `permission_policy` on a custom tool. Permission policies in Managed Agents are in beta.